A photo-printing app shows help articles before its contact form, hoping customers solve simple problems alone. Whatever still gets submitted goes to a Claude-based ticket router. The developer measures the router closely but has no figure for the people who never needed to file a ticket.

Self-service deflection rate covers that earlier stage. It is the percentage of potential tickets resolved through self-service options before they enter the routing system. A higher rate indicates effective pre-routing triage, meaning the sorting that happens ahead of the router.

The aim is a deflection rate of 20–30 percent, and top performers achieve 40 percent or higher. It is one of the success criteria that can be useful whether or not a large language model is involved. For the photo app, a customer who fixes a cropping problem with an article counts toward this rate.